Jackie Vullinghs, a Partner at the venture capital firm Airtree, was asked by Anthropic what had been surprising about how people across the firm picked up Claude Cowork. Vullinghs answered that the team self-organized around building new workflows and Skills, which automate routine tasks, rather than waiting to be shown what was possible.